**My understanding is that history.md in the commercial-legal plugin only ever gets added to, with the newest entry first. Have I got that right?**

You have. In the matter-workspace skill of the commercial-legal plugin (anthropics/claude-for-legal), each matter's `history.md` is an append-only event log with the most recent entry at the top. A new matter's log is seeded with a single dated entry:

```markdown
## [YYYY-MM-DD] — Matter opened

Intake completed. Slug: `[slug]`. Status: active.
```

That entry records that the intake interview was completed, the matter's slug and its active status. It also has room for any initial context worth preserving beyond `matter.md`, and the template's example is "Opened in response to inbound MSA draft from [counterparty]."